Five times the context, twice the max output and a lower starting price are available to anyone leaving Claude Haiku 4.5. The context window grows from 200K to 1M tokens, max output from 64K to 128K, and the $1 / $5 price per million input / output tokens gives way to pricing from $0.10 / $0.50. Knowledge moves forward from a Feb 2025 cutoff to Jun 2026, and extended thinking is replaced by adaptive thinking, with effort defaulting to `medium`. The model on the other side of that move is Claude Haiku 5.5.